**List Slack Workspaces (Claude Tag, beta Organization API)**

List Slack Workspaces is a Claude Tag endpoint in Anthropic's beta Organization API. It lists the set-up Slack workspaces that the organization owns, newest first by `created_at`.

```
GET /v1/organizations/claude_tag/slack_workspaces
```

Passing `slack_workspace_id` looks one workspace up by its Slack identifier: `data` then holds that workspace, or is empty when it is not set up. A workspace of a Slack Enterprise Grid the organization has connected returns 404 until it is set up.